**One retry helper for every call?**

*A chatty library maintainer:* I wrote a neat wrapper that catches Claude refusals and walks down a list of models until one answers. I'd love to route all our traffic through it, including the calls that enable Resumable Messages. Any reason not to?

*Answer:* Leave those calls out of the wrapper. The simple pattern, which checks for `stop_reason: "refusal"` and sends the same request to the next model, is for requests without Resumable Messages. When the refused request has Resumable Messages turned on, a separate procedure applies, published as "Refusals and fallback with Resumable Messages," and you follow it in place of the loop. Have your code branch on whether the original request enabled the feature.